A marina's berth-booking server listens on port 8443, and the developer also wants Claude's login sent on lookups only. No field in the create request seems to cover either wish.

The Claude Tag API (beta, available to Claude Enterprise organizations only) doesn't have those settings. A Bundle credential added through it applies to HTTPS requests on port 443 that match its `allowed_hosts` and `path_prefixes`, whatever the HTTP method, and a host entry that includes a port is refused. A limit on HTTP methods, another port and extra JWT claims are all examples of settings outside the API.

A credential that carries any such setting shows `read_only` as `true`. The marina's code can read it, but updates and deletes return `400` with `credential_read_only`, and people make those changes in claude.ai.